A freelance developer has been hired to add live analysis to a client's Zoom sales calls. She wants to send the client a checklist of what must be in place before she starts coding.

The Zoom plugin's AI Integration guide, in Anthropic's knowledge-work-plugins repository, lists three prerequisites. The first is a way into the meeting's media: either access to RTMS, which gives real-time media access, or the Meeting SDK (Linux). The second is an AI/ML service, for which the guide names OpenAI, Azure or a custom one. The third is real-time processing infrastructure.

Two of the three items leave a choice open. The client can supply RTMS access or go with the Linux Meeting SDK, and can pick among OpenAI, Azure and a custom service. The processing infrastructure is listed without alternatives.